Giving Claude a chance to fix its mistake and retry requires a Model Context Protocol (MCP) client to pass tool failures back instead of aborting. The Python client in the 2026-07-28 tutorial does so for two kinds of failure, marking each as a failed `tool_result`. A tool that ran and failed shows up as a returned result whose `is_error` is set. A call that never completed, such as one the server rejected or one cut off by a closed connection, shows up as a raised `MCPError`. Both come from `call_tool` in Python MCP SDK 2.4.0 or higher; output-schema mismatches raise another error and aren't returned to Claude.

```python
{"is_error": bool(result.is_error)}  # field used when call_tool returned a result
{"is_error": True}                   # field used when call_tool raised MCPError
```